Quizzes, polls, surveys and team check-ins can be created from inside Claude, and recurring standups and pulse workflows can be run there too, according to a plugin listing in the Claude marketplace. Support for Q&A and interactive team participation appears on the same capability list. The plugin offering these activities is Polly, which brings team engagement workflows into Claude.